**`ThinkingCapability` (Claude Models API)**

`ThinkingCapability` gives thinking capability details for a model in the Claude Models API. Its `supported` field is a boolean that says whether the model supports the capability. Its `types` field is a `ThinkingTypes` object, which lists the supported thinking type configurations under four keys: `adaptive`, `between_tools`, `disabled` and `enabled`.

```
ThinkingCapability object
  supported: boolean
  types: ThinkingTypes
    adaptive: CapabilitySupport
    between_tools: CapabilitySupport
    disabled: CapabilitySupport
    enabled: CapabilitySupport
```